To find a record of API activity for Claude Models on Google Cloud (Anthropic managed), look in your Google Cloud project for audit entries filed under the service name `claude.googleapis.com`. Anything that doesn't travel through that service falls outside those entries, so they aren't a record of all activity. The system that writes them is Cloud Audit Logs.